"Start with Discovery" is one of the best practices Brex developed as it adopted Claude Code, Anthropic's agentic coding solution. In Anthropic's October 2025 article, the practice is explained through an observation by Sumeet Marwaha, Brex's Head of Data & Analytics: "Being able to find what you need is not really stored in some staff engineer's brain anymore. It's in the codebase, accessible to everyone."